The `--scan` option of the `prefix_diff.py` script reports scan leads: heuristic pointers to code likely to break preserved thinking on the Claude API, where a replayed `thinking` block passes the prefix check only if the conversation before it is unchanged. A scan lead is one of three diagnostic signals. The others are the script's attribution line, such as `tools: X added`, and the `pattern` word with its `kind`, a vocabulary that the script shares with the API's diagnosis header. The remedy is an append-only request wherever such a form exists. Client-side truncation or compaction has no form that keeps the thinking without the `compact-2026-09-04` beta.